# Rejecting versus letting through: a comparison from the Anthropic TypeScript SDK

The contributor guide `CLAUDE.md` in anthropics/anthropic-sdk-typescript names situations where the SDK raises an error or checks something itself, and others where a throw or a check is a mistake.

| Situation | Treatment |
|---|---|
| Credentials, a workspace ID or a project can't be resolved from the options and the environment | `AnthropicError` |
| The token endpoint refuses a token exchange | `WorkloadIdentityError` |
| A token exchange loses its connection | `APIConnectionError`, like any other request |
| More than one of `apiKey`, `authToken`, `credentials`, `config` and `profile` is given | `TypeError` |
| A path lies outside the working directory | Client-side check |
| A union has an unknown member | No throw |
| The model sends tool input | No re-validation against its schema |

The path row and the tool input row turn on one principle, which is not to validate what the API validates. Tool input is therefore left unchecked against its schema. The API never sees a path outside the working directory, so that check falls to the client. The guide also notes that `AgentToolContext.maxFileBytes` is a cap that can be configured.

Unions get a compile-time safeguard in place of a runtime error. Known cases are handled in a `switch`, and where overlooking a member would cause a bug, it closes with:

```ts
default: checkNever(value)
```

The helper lives in `src/internal/utils/values.ts` and accepts a `never`. An unhandled known member makes the code fail to compile, and because `checkNever` has no runtime effect, an unknown member that reaches it raises nothing.